# Troubleshooting: `Prompt is too long` when a second error is involved

**Symptom.** Claude Code reports `Prompt is too long`, and freeing space with `/compact`, the command that summarizes earlier turns, does not clear it.

**Background.** This message is one of Claude Code's request errors, which concern the content of a request. Most are API rejections passed back to you, while a few originate in Claude Code before it sends anything. The message ordinarily means the conversation exceeds the model's context window, but in two situations another error is the one to address.

**Check 1: does the message name a cause?**

```text
Prompt is too long · automatic compaction failed: <the underlying error>
```

Here Claude Code tried to compact automatically on this turn, and the attempt broke on a different problem, for instance an authentication failure or a model that is unavailable. Resolve whatever follows the colon. Until then `/compact` runs into the identical error. If your version is older than v2.1.229, you will not see this longer form, because those versions reported a failed automatic compaction as plain `Prompt is too long`.

**Check 2: are you on v2.1.305?** On that version the message can stand in front of an unrelated 400 or 422 error from the API. The conditions are a session with many MCP tools and a direct connection to the Anthropic API. Update Claude Code to v2.1.306 or later to see the original error.

**If neither check applies,** treat the message at face value: run `/compact` to make room, or `/clear` to start a fresh conversation.